**One failure is loud, the other is quiet**

Debugging a hiking-trail assistant, a developer finds an explicit error when the agent opens a park's page by address, while searches about the same park simply never mention that site. Both symptoms share a cause.

The assistant runs on Claude Managed Agents (beta, header `managed-agents-2026-04-01`) in a cloud environment, the sandbox configuration, with `limited` networking. The `web_fetch` and `web_search` tools run on Anthropic's servers, yet `allowed_hosts` still applies to them, and each handles an unmatched host in its own way. A `web_fetch` call for a URL on such a host returns an error result to the agent. `web_search` omits results from such hosts.

Adding the park's host to `allowed_hosts` addresses both cases, and it also opens that host to the sandbox.